Late on a release day, a mobile app developer asks Claude to kick off a long build and deal with the result. He would rather Claude not pause for a guessed length of time, look, find the build unfinished, and pause again.

In Claude Code, the Monitor tool offers a different way to wait. It runs a command in the background and sends each line of output back to Claude. Anthropic's changelog says this lets Claude wait on a build or a deploy and respond when something happens, "instead of sleeping and checking back."

The same approach covers the deploy that follows his build. If he uses Claude Code on Amazon Bedrock, Google Cloud, or Microsoft Foundry, or with telemetry or nonessential traffic disabled, Monitor needs version 2.1.310 or later.